A paralegal at a mid-sized firm in May 2024 had a lengthy contract to review and worried that an AI assistant would lose track of the early clauses by the time she reached the end. She asked how much text the group subscription could take in at once.

The Claude Team plan launched on May 1, 2024 with a 200K context window, which is the amount of material Claude can work with in one conversation. Anthropic said this lets businesses process long documents such as research papers and legal contracts. It named two other uses as well: discussing complex topics such as financial forecasting and product roadmapping, and maintaining multi-step conversations such as customer support inquiries and project planning discussions. Her contract review matched the first use Anthropic listed.